**Q: Random idea: instead of building a search index for my MCP tools, could I just ask another LLM to pick the right ones? Is that a real thing people do?**

Yes, it is called the subagent-based strategy, and it is one of the search strategies for progressive tool discovery in Model Context Protocol (MCP) hosts. Progressive discovery loads tool definitions into context only as needed. When the main model invokes the `search_tools` meta-tool, a secondary model selects the tools for the task. That secondary model is often a small and fast one, such as Claude Haiku or Gemini Flash.

The approach usually works very well. The tradeoff is price: it can be more costly than embedding-based search (vector similarity over tool descriptions) or keyword-based search (BM25, regex).